**Q: We're only piloting customer-managed keys with Claude. If we drop the pilot, can we undo the purge protection change on our Azure vault?**

No, that change is permanent. Purge protection on an Azure Key Vault can't be turned off after it has been turned on. You can't skip it for a pilot either, because a vault that holds a Claude customer-managed encryption key (CMEK) must have it.

The setting appears as `properties.enablePurgeProtection` in the output of `az keyvault show`. It has to be `true`. Both `false` and `null` mean the vault isn't ready, and you must enable purge protection before going further. Choose the pilot vault knowing that the setting will stay on.